**Keeping drawings in Claude Desktop on 3P away from public sites**

An administrator may want Claude's charts, diagrams, and question forms to keep working in Claude Desktop on third-party (3P) 20.3155.0 or later without loading anything from the six public library and font sites, which include `cdn.jsdelivr.net` and `esm.sh`. Leaving out the `allowedEgressHosts` list achieves that for tasks and chats. It doesn't cover Code sessions on a device configured only by the local configuration file, since all six sites are open to drawings there. The setting under which drawings work but contact no site is `disableNonessentialServices` with the value `true`.